**A pairing session: first day with Claude Platform docs in Claude Code**

A new engineer opens Claude Code beside a colleague and finds two tools that both end in `search_docs`.

"Which of these reads Anthropic's platform docs?" she asks.

He points at `mcp__claude-platform-docs__search_docs`. "Claude Code builds the full name from `mcp__` and then the server's name. The test is whether that server name contains `claude-platform`. The other tool comes from a different server, so the matching name `search_docs` doesn't make it the one we want."

"And that server is what we're supposed to use?"

"The Claude Platform docs MCP server is the recommended way to read the current docs on platform.claude.com from an agent session. Besides `search_docs` it has `get_doc`, `get_navigation` and `get_api_endpoint`."

She explains her assignment: learn what the Claude API offers, then move an old service to a newer Claude model.

"Those are two pages," he says. "For the survey, open the Features Overview at `https://platform.claude.com/docs/en/build-with-claude/overview.md`. It lists the platform's features, says what each one is for, and says where each is available. Check that last part before you design around a feature."

"And the move?"

"Start at `https://platform.claude.com/docs/en/about-claude/models/migration-guide.md`. That page lists the migration guides, and there is a separate guide for each target model. Decide which model the service is going to, find its guide in the list, and fetch that guide next."